**File types checked by Claude's Microsoft 365 connector**

Claude's Microsoft 365 connector takes part in sensitivity label blocking, a public beta for Enterprise plans that Anthropic announced on November 18, 2026. Under this feature, an organization picks Microsoft Purview sensitivity labels and Claude won't read, on a best-effort basis, the content that carries them. According to Anthropic, the connector checks only Word, Excel, PowerPoint, PDF, and MP4 files for those labels.